No error appears in the logs of a board game cataloging site, yet the `components` value for every game arrives as `{}`. The developer wrote that part of the schema as a placeholder and planned to fill it in later:

```json
{ "type": "object", "additionalProperties": false }
```

With structured outputs, which constrain Claude's response to a JSON Schema, the Claude API accepts an object whose `properties` is missing or empty. The request succeeds, and that is why nothing was flagged. But an object that names no keys gives Claude only one possible value to return, the empty object. Listing the keys fixes it:

```json
{
  "type": "object",
  "properties": {
    "dice": { "type": "integer" },
    "cards": { "type": "integer" }
  },
  "required": ["dice", "cards"],
  "additionalProperties": false
}
```